`send_to_agent` tasks or messages a roster member, and `list_agents` shows the roster. In Claude Managed Agents (beta), both delegation tools are given automatically to the thread of the coordinator, the agent configured with `multiagent`; a thread is an agent's context-isolated event stream within the session. The coordinator decides when to use them, so there is no orchestration code to write, and the client still creates one session and reads one stream.